**Plan-validate-execute defined**

In Agent Skill authoring, the term plan-validate-execute describes a fixed order of work. Claude first records what it intends to do in a structured format. A script then checks that record, and Claude carries out the plan after the check. The pattern exists because Claude can make mistakes when a task is complex and open-ended. It fits four kinds of work: batch operations, destructive changes, complex validation rules and high-stakes operations.